**The Enable artifact connectors toggle**

**Enable artifact connectors** is a toggle in admin settings that an Owner controls. It decides whether Claude Code artifacts, the web pages published from sessions to claude.ai, can make MCP connector calls for the organization. With the toggle off, a connector-backed page still renders, but its live sections stay empty for viewers in the organization. Connector calls from artifacts also require Claude Code v2.1.209 or later and a Pro, Max, Ultra, Team, or Enterprise plan.